The Owner role has a direct say in recovery from an Inference hooks circuit breaker trip, the state in which Anthropic has stopped enforcement after sustained failures of the AI security server. An Owner can turn **Enforce verdicts** back on whenever they choose, with no waiting period for the automatic reset. One side effect needs attention: when an Owner changes the configuration, Anthropic's automatic recovery checks stop. Inference hooks are available only to Claude Enterprise organizations.